A cache write, the step that stores tokens in the prompt cache, has two prices on Claude Mythos 5.1. The 5-minute cache write is $12.50 / MTok and the 1-hour cache write is $20 / MTok, where MTok means one million tokens. Each is above the model's base input price of $10 / MTok. Claude Mythos 5.1 is available only to organizations verified through Anthropic's verification programs.